**Comparison: Three Kinds of Things a Team Can Build in Major**

Major is a Claude-powered platform for building a company's internal tools. Its Claude Marketplace listing describes three kinds of output, which differ in how they start and in what they deliver.

| | Dashboards | Workflows and agents | Internal apps |
|---|---|---|---|
| Starting point | The user describes a dashboard | An existing manual process | A chat |
| Result | One shareable view of live data | Automation that runs on a schedule | Trackers, portals, approval flows |
| Stated purpose | "See your business in one place" | "Hand off repetitive work" | "Build the tools your team needs" |

Dashboards are for viewing information. After a user describes one, Major builds it and pulls live data from the company's databases and SaaS (software-as-a-service) tools into a single view that can be shared.

Workflows and agents take over repeated tasks. The listing says Major turns manual processes into workflows and agents that run on a schedule and work the same way every time.

Internal apps are the tools a team needs for its own work. Users chat their way to them, according to the listing, "without waiting on engineering."

Alongside these three capabilities, the listing describes connections to systems the company already has. Major connects to a CRM (customer relationship management system), chat, a data warehouse, a database, and other tools, and the credentials are kept server-side.